**Required labels: `agent-building`, `agent-complete`, `tests-failed`**

`agent-building`, `agent-complete` and `tests-failed` are the three labels that Anthropic's Long-Horizon Coding Agent demo requires in the target GitHub repository. The deployment checklist in LEARNINGS.md assigns each a color: yellow for `agent-building`, green for `agent-complete` and red for `tests-failed`. Creating them is the last item of GitHub repository setup for a new fork of the archived project, listed after the secrets and variables.